To have campaign copy written against your real references and stored right beside them, collect those references in one place first: the brief, the brand guidelines, and two or three past pieces that performed best. Once Claude Cowork is pointed at that location on your machine, Claude reads the files and returns every asset there, one file per asset. This location is called the working folder.